A block entry in a Claude Tag Bundle refuses matching requests that pass through Agent Proxy, but alone it does not stop Claude's fetch tool or plain HTTP requests. In an Anthropic-hosted environment, those two follow the environment's network access setting. Keeping them away from a blocked host also requires an environment that doesn't allow the host. Block entries are a type of domain entry in the Claude Tag API, a beta available to Claude Enterprise organizations only.